**Where Claude apps gateway's bind address and external URL are set**

In the example AWS deployment of Claude apps gateway (a sample to adapt, not a supported production setup), the gateway binds to `0.0.0.0` on port `8080`, advertises an external origin such as `https://claude-gateway.internal.example.com`, and trusts the Application Load Balancer's subnets as proxies. Those four values are `host`, `port`, `public_url` and `trusted_proxies`, and they sit together in the `listen` block of `gateway.yaml`. Four other top-level blocks complete the file: `oidc`, `session`, `store` and `upstreams`.

```yaml
listen:
  host: 0.0.0.0
  port: 8080
  public_url: https://claude-gateway.internal.example.com
  trusted_proxies: [<your-alb-subnet-cidrs>]
```